**Map field raises an error in the Java SDK**

*We're porting a structured outputs extractor from Python to Java. The Python version accepted a `dict` field without complaint, yet the Claude Java SDK errors on our map field. Is Java just missing support? A Ruby port is next.*

Expect the same result in Ruby. Both the Claude Java and Ruby SDKs raise an error when a structured outputs schema contains a map, dictionary, or record type, since such a type lists no keys and Claude can return only listed keys.

Python wasn't really supporting it either. The Python SDK sends a `dict` as an object with empty `properties`, for which Claude can only produce `{}`. List each key as a field of the class or schema you pass, or use an array of `key`/`value` items if the keys are unknown.